Hooks, environment variables and managed-only settings like `allowManagedPermissionRulesOnly` can all be delivered to an organization's Claude Code clients from Anthropic's servers. Nearly anything that `settings.json` accepts can be sent this way, written as JSON. The exception is a small set of settings that only OS-level policy can deliver. The feature that carries this JSON is server-managed settings, which Owners on Claude for Teams and Claude for Enterprise plans edit in the claude.ai console.